With his cells filtered and his genes chosen, a neuroscientist still has to tell the model where the original counts are and which sample group each cell belongs to. In scvi-tools, the `setup_anndata()` function registers data for the model, as the data preparation reference in the scvi-tools skill of Anthropic's Bio-Research plugin explains. The basic call for the SCVI model takes the AnnData object and a `layer` argument, which names the layer that holds raw counts:

```python
scvi.model.SCVI.setup_anndata(adata, layer="counts")
```

When the data has batch information, `batch_key` is added. Its value is the name of the column in `adata.obs`, the cell metadata table, that records each cell's batch:

```python
scvi.model.SCVI.setup_anndata(
    adata,
    layer="counts",
    batch_key="batch"  # Column in adata.obs
)
```